In TypeScript, replacing request parameters during an automated Claude tool loop has a consequence for history. The iteration's assistant message and tool result are discarded, and the following API call uses exactly the state you set. The beta tool runner in the Claude TypeScript SDK behaves this way after either `pushMessages()` or `setMessagesParams()` is called in the loop. To look at the present values, read `runner.params`.